Developers who call the Claude API from C# or PHP gained SDKs from Anthropic in 2025. For C# code, the GitHub repository is `anthropics/anthropic-sdk-csharp`, the C# SDK, whose beta launch was on September 8, 2025. For PHP code, the repository is `anthropics/anthropic-sdk-php`, the PHP SDK, which had entered beta earlier, on August 27, 2025.